**Avoiding lockouts when restricting Claude by IP address**

Users could be locked out of Claude if their Enterprise organization leaves a required block of IP addresses off its approved list. To prevent this, gather the CIDR range (the notation for such a block) for every office location, every VPN exit point and every other approved access point before sending the list to Anthropic. That complete list is the preparation for IP allowlisting, which only Claude Enterprise plans offer.